**`kubectl rollout status` and `get pods` for a Claude Enterprise MCP tunnel**

`kubectl rollout status` is the first of two commands that watch a change roll out to a Claude Enterprise MCP tunnel on Kubernetes. It targets `deployment/mcp-tunnel`. The second, `kubectl get pods`, lists the pods labeled `app.kubernetes.io/component=gateway`. Installs managed with Helm, Argo CD and `kubectl apply` all use this pair, shown here with the default name `mcp-tunnel`:

```bash
kubectl -n mcp-tunnel rollout status deployment/mcp-tunnel
kubectl -n mcp-tunnel get pods -l app.kubernetes.io/component=gateway
```